**We're about to build on Anthropic's Compliance API. What should we decide before writing code?**

A production Compliance API integration comes down to three design choices. The first is how it consumes the Activity Feed, the stream of recorded activities: by polling time windows or by following a saved cursor. The second is how its output correlates with your security information and event management (SIEM) system. The third is where long-term copies of activity and content will live. None of the three is settled by the endpoints themselves. They are independent of the endpoints, so you weigh the tradeoffs of each as an architecture decision.